Letting Claude work inside a complete desktop computer environment takes tools made for that purpose. Anthropic built such a set and calls it Computer Use. Someone deciding between Anthropic's applications can separate them by where they operate: Claude Code is the coding assistant that lives in the terminal, while the tools that give Claude a whole desktop to interact with belong to Computer Use.